**`effort` parameter on the Agent tool**

`effort` is a parameter that Claude Code 2.1.292 added to the Agent tool on October 6, 2026. The Agent tool is what Claude uses to run a sub-agent. With the new parameter, Claude could run that sub-agent at the effort level the user asks for. The command `claude --version` confirms whether an install is at 2.1.292 or later.